An in-house developer at a furniture retailer wants each incoming camera picture shown in a panel of his Windows form, and asks whether the event handler can update the control straight away.

Video frame events in a Zoom Video SDK WinForms app must be marshaled, meaning handed over, to the UI thread first. The UI Integration Guide for Zoom Video SDK Windows in the Zoom plugin (anthropics/knowledge-work-plugins) does it this way:

```csharp
private void OnPreviewVideo(object sender, VideoFrameEventArgs e) {
    // Must marshal to UI thread
    if (InvokeRequired) {
        BeginInvoke(new Action(() => OnPreviewVideo(sender, e)));
        return;
    }
    
    // Display bitmap in PictureBox
    _selfVideoPanel.Image?.Dispose();
    _selfVideoPanel.Image = e.Frame;
}
```

When `InvokeRequired` is true, the handler re-invokes itself with `BeginInvoke` and returns. Once running on the UI thread, it disposes the previous image and sets the `Image` of the PictureBox `_selfVideoPanel` to `e.Frame`, the new bitmap.